**Why Claude Code error-status dashboards need a check after version 2.1.346**

An alert or dashboard that counts the error status in Claude Code's OpenTelemetry data needs a review once installations reach version 2.1.346. Starting with that release, published December 11, 2026, a turn that failed carried the status error. The spans also gained more detail for investigating what happened: the settings of the request, the names of tools, and the attribute `error.type`.